**Does re-attaching a Bundle change its attachment's identifier?**

Detaching a Bundle from a Slack channel or workspace and attaching it there again does not produce a new identifier. In the Anthropic Terraform provider, a given pairing of Bundle and target always yields the same value, while different attachments, called Bundle Targets, never share one. This stable and unique value begins with `btgt_` and is the read-only `id` attribute of the `anthropic_beta_claude_tag_bundle_target` resource.